**The advisor and orchestrator patterns**

The advisor pattern and the orchestrator pattern are the two shapes in which Anthropic measured adding a second model to a Claude workload. Both are multimodel architectures, which count as tradeoff levers on Claude Platform because they exchange cost for intelligence. Anthropic describes the multimodel levers as narrower than prompt caching, which was usually the largest lever in its measurements. The webinar "Building on the Claude Platform" gives a walkthrough of both patterns.